**`errored` results for async tools inside a batch**

`errored` is the result that batch processing gives a Messages API request containing the wait tool or a `tool_result` block with a `status` field. Async tools aren't supported in batches on Claude Platform, and the failure shows up as this result rather than as the 400 error used for async tool problems elsewhere. The remedy is to send the request outside a batch.